The maker of a coding tutor wants the agent to install whichever library a student's exercise calls for. She has been assembling registry addresses one at a time, adding a new hostname after each failed install.

Claude Managed Agents (beta) offers a single setting instead. In a cloud environment (the configuration for the agent's sandbox) with `limited` networking, `allow_package_managers` defaults to `false`. Setting it to `true` opens a set of public package registries and code hosts, in addition to the hosts she names in `allowed_hosts`. With the Python SDK:

```python
environment = client.beta.environments.create(
    name="python-dev",
    config={
        "type": "cloud",
        "networking": {"type": "limited", "allow_package_managers": True},
    },
)
```

The set includes hosts such as `pypi.org`, `registry.npmjs.org` and `github.com`. Anthropic maintains this list and can change it.